**I always assumed Opus burns more tokens than Sonnet no matter what you set. Is that still true if I turn Claude Opus 5.5's effort all the way down?**

No. Effort, the request setting that trades cost for intelligence, changes that picture. On Anthropic's SWE-bench Pro subset, counted over 478 coding problems, Claude Opus 5.5 at `low` effort did less work per task than Claude Sonnet 5.5 at its default effort, `high`. It produced a little over half of Sonnet 5.5's output tokens. Its cache reads, meaning prompt content billed as read back from the prompt cache, came to a little over a third of Sonnet 5.5's. At its own default of `medium`, Claude Opus 5.5 did slightly more work per task than Claude Sonnet 5.5 did.